**When's the right moment to grab the migration log during a Kubernetes rollback of self-hosted Claude Managed Agents? Can it wait until Helm exits?**

Don't wait. In both upgrades and rollbacks, read the migration log (the record of the database schema change that precedes server startup) while `helm upgrade` is still waiting. The migration runs as a Job, and its log can disappear once that Job stops retrying.

With `$server` set to your server Deployment's name, the command is:

```bash
kubectl -n cma-server logs job/$server-migrate
```

If an upgrade has failed and the log is already gone, rerun `helm upgrade` and read the log while Helm waits.